Knowing which deals have stalled and which deserve pursuit is something each sales rep at IDC Research (IDC) could learn within minutes, as Anthropic described in its article of October 28, 2026. The input for this assessment is an export from the company's CRM (customer relationship management) system. Reading that export and reporting to the reps is the job of a tool that was built with Claude and run by IDC's sales team.